# Questions from a new Team or Enterprise member about Claude Code in the cloud

**I typed `/web-setup` in Claude Code and it isn't listed. Why?**
The command, which connects GitHub from your terminal, is hidden while your organization's Quick setup setting is off. Off is the default on Team and Enterprise plans.

**What is Quick setup, and who controls it?**
It is an organization setting that shortens GitHub and environment setup for members. Ask an Owner, who can switch on the **Quick setup** toggle at **Organization settings > Claude Code** (claude.ai/admin-settings/claude-code).

**Does it change anything in the browser?**
Two things change during browser onboarding. The prompt to install the Claude GitHub App is skipped, and the **Default** cloud environment is created for you, so you don't see the environment form. A cloud environment is the saved configuration that controls network access, environment variables, and setup scripts.

**What do I need to move tasks between my terminal and the cloud?**
You need the Claude Code CLI, signed in to the same claude.ai account. From there you can start new cloud sessions or pull existing ones into the terminal.

**Does the session stop when I shut my laptop?**
No. Cloud sessions persist, and you can monitor them from anywhere, including the Claude mobile app.

**I'm halfway through a terminal session. Can I send it to the cloud?**
The CLI can't do that. Its handoff runs in one direction only: `--teleport` brings a cloud session into your terminal, and an existing terminal session can't be pushed the other way.

**Is the Desktop app different?**
Yes. For a local session in the Desktop app's Code tab, open the session menu and select **Continue in cloud**.